"We never touched the ordering code, so why did the assistant's wording change overnight?" asks a developer at a bakery chain. A teammate had edited the wholesale-order assistant's instructions the previous evening, and every run since has followed them.

The cause is how the code names the agent in Claude Managed Agents, a beta feature of Claude Platform. An agent is a versioned config, and `POST /v1/sessions` starts a run of it. The `agent` field accepts two forms:

```
agent: "agent_abc123"                 // shorthand: latest version
agent: {type: "agent", id, version}   // one specific version
```

The bakery's code passes the plain string, so each new session picked up the version that the teammate's update created. To hold wholesale orders on a known version, the developer switches to the object form and supplies the stored agent ID and version. The string remains right where the newest version is wanted.